**Who has to support discovery, and who may skip it**

Tomás maintains a small Model Context Protocol (MCP) server for a bike shop's inventory. His only client is a script that always makes the same call and never asks what the server can do. He wonders whether he can leave out the code that describes his server, and whether the script must ask first.

SEP-2575 ("Make MCP Stateless", created 2025-06-18) answers the two questions differently. The RPC involved is `server/discover`, through which a server advertises its protocol versions and capabilities. Servers MUST implement it, so Tomás has to write the handler. Clients MAY call it but are not required to, so his script is free to invoke any RPC without calling discovery first.

The proposal is Final and kept as a historical record; the current MCP specification and its changelog hold the authoritative requirements.